**`tools.custom.permission_policy`**

`tools.custom.permission_policy` gives the permission policy for a custom tool in the `anthropic_beta_agent` data source, the part of the Anthropic Terraform provider (public beta) that reads a Claude Managed Agents agent. The attribute is read-only and is not guaranteed to be present. Its schema entry says:

```
permission_policy (Attributes) Permission policy for this tool. Can be absent when none was set, which means always_allow.
```

A missing value therefore has a defined meaning, and the tool is to be read as having the `always_allow` policy.